**Q: I assumed `input_tokens` and `output_tokens` on a Managed Agents session only describe the latest turn, so I was going to add up each reading. Correct?**

That would count tokens more than once. On a Claude Managed Agents session object (beta, returned by `POST /v1/sessions`), `usage` is cumulative for the whole session. `usage.input_tokens` is the total input tokens consumed across all turns, and `usage.output_tokens` is the total output tokens generated across all turns. Each value is already the running total.

```json
"usage": {
  "input_tokens": 0,
  "output_tokens": 0
}
```

Both fields are optional numbers in `int64` format, so have your code handle a response that omits them. The same `usage` object also reports prompt cache activity in `cache_creation` and `cache_read_input_tokens`.